**I have six unrelated bugs listed in a Slack thread. Can Claude Tag work on them separately instead of piling everything into one conversation?**

Yes. Claude Tag, which is Claude working in Slack, can fan work out across threads. Give Claude the list of independent tasks in a channel thread and ask it to open one thread per task.

For each task, Claude posts a top-level message in that same channel and does the work in the replies under that message. It also replies in the thread where you asked, with a link to each new thread, so you can reach all six from the place you started. This pattern is meant for tasks that are independent of one another.